**We're on message threads, so I assumed I never have to upload the whole history again, even when recovering a broken turn. True?**

Only partly. With the Resumable Messages beta on the Claude API, recovering an unfinished turn that has no usable resumption token on a message thread normally takes a new create request that contains the full conversation. The one exception is a request that does nothing but add a `user` message, such as asking Claude to continue after you've prepared the turn.

Even that exception has a catch. If the request that adds the `user` message comes back with the error code `thread_not_found`, switch to a new create request with the full conversation. Keep the history available on your side for both cases.